An engineer building a streaming appliance learns that a company which wrote part of his video library also holds patents. He asks whether that company's patents cover him, and how far.

Section 11, "Patents," of the GNU General Public License v3.0 applies; THIRD_PARTY_NOTICES.md in anthropics/skills reproduces it for FFmpeg 7.0.2. A "contributor" is a copyright holder who authorizes use under the License of the Program or a work it is based on, and the work so licensed is its "contributor version." Each contributor grants a non-exclusive, worldwide, royalty-free patent license under its "essential patent claims" to make, use, sell, offer for sale, import and otherwise run, modify and propagate that version's contents.

Those claims are the ones the contributor owns or controls that permitted making, using or selling of its version would infringe. Claims infringed only through further modification of the contributor version are excluded.